A tracer provider is the first of two prerequisites for tracing tool calls with OpenTelemetry in a Claude Managed Agents self-hosted sandbox. It has to be registered in the process of the SDK environment worker (Python, TypeScript or Go), since that process emits the tool spans and the API emits none for sandbox-run tools. The second prerequisite is that the sandbox can reach your tracing backend. With both in place, the worker emits tool spans under one `anthropic.environment.work` span per work item.